**ZDR org plus HIPAA readiness: one Google Cloud project or two?**

Two. In the Claude Console, Claude Models on Google Cloud (Anthropic managed) lets you enable HIPAA readiness only for an organization that has no zero data retention (ZDR) arrangement. A company whose organization has ZDR takes this path:

1. Set up a separate organization in another Google Cloud project.
2. Get active negotiated pricing with Anthropic for that organization as well.
3. Open the Claude Console with `roles/claude.admin` and enable HIPAA readiness there.

The **HIPAA compliance** card can take a day or more to appear after the pricing takes effect. The last step is irreversible: the configuration is permanent for that organization, and an administrator can't disable it.